The freshness guide in the legal-builder-hub plugin, part of Anthropic's claude-for-legal repository, warns authors about `last_verified`, the date on which they last confirmed a skill's bundled references were current. It says a skill that keeps bumping this date without actually re-verifying is worse than one that lets it go stale. In the guide's words: "The stale date is honest about what the author did. The bumped date is a claim the user relies on."